A customer walks into Ravi's auto repair shop asking for a free tire rotation that the website chat supposedly promised. The shop has never offered one. Ravi's chat bot runs in GoHighLevel, and he wants to know whether it makes things up and why.

In MakeBox's AI Agents for GoHighLevel plugin for Claude, the skill for this is `review-agent-answers`. It checks how a GoHighLevel AI agent really answers customers, and it finds wrong, invented or unhelpful answers along with their cause. An offer that doesn't exist is an invented answer, so Ravi's case is one the skill is described as looking for.

The skill has a second use that applies earlier: it tests an agent with sample questions before launch. When Ravi later prepares a phone agent for the shop, he can use `review-agent-answers` to try it out first.